The `tools` array in a Claude Messages API request (`POST /v1/messages`) holds tool definitions. A tool can be written as an object with a `name` and an `input_schema` that describes its inputs. In this example the schema is an object with two string properties, `location` and `unit`, and only `location` is required.

```json
"tools": [
  {
    "input_schema": {
      "type": "object",
      "properties": {
        "location": {
          "description": "The city and state, e.g. San Francisco, CA",
          "type": "string"
        },
        "unit": {
          "description": "Unit for the output - one of (celsius, fahrenheit)",
          "type": "string"
        }
      },
      "required": [
        "location"
      ]
    },
    "name": "name"
  }
]
```